**Decision guide: how much of a Claude app eval belongs in the repo?**

At the end of `/claude-api build-eval` you are offered three choices for storing the eval. The underlying question is whether you'll run it again. An eval earns its keep through reruns: a new model arrives, traffic changes from one quarter to the next, or someone rewrites the prompt, and the same cases are scored once more.

Get the numbers before you pick. Total the files and bytes under `.claude/hillclimb/<flow>/`, the eval's artifact directory, both with and without `traces/`, the folders of run transcripts. Include the runner and input files in both totals. The gap between the two figures is the price of keeping transcripts.

| Choice | What goes in | Pick it when |
|---|---|---|
| Commit the eval (recommended) | Runner, inputs, grader, and `.claude/hillclimb/<flow>/` minus `traces/` | You expect to rerun it |
| Commit the eval and transcripts | The same, plus `traces/` | The transcripts are themselves evidence you want in the repo |
| Don't commit | Nothing | It was a one-off with no rerun planned |

The middle row has a narrow test. Having transcripts on disk isn't a reason to version them. They justify their size only if their content is something the repository should hold as evidence.

The last row is just as narrow. If you can name a future model change or prompt rewrite that you would want scored, the eval isn't a one-off, and the first row applies.